**Can teammates use the controls skill I built in Claude Cowork?**

*Our process owners all format their SOX documents differently. I built a skill that does it my way, but isn't that only for me?*

You can share it. A custom Claude Cowork skill such as `/controls-package`, saved from your own controls-documentation task, carries your risk and control matrix (RCM) columns, your control-ID scheme and your narrative voice. Once you share it with teammates, every process owner produces the same package of narrative, matrix and flowchart. Internal audit then sees one consistent format across the cycle.